**Q: After editing the config on my self-hosted Claude Managed Agents server, I went looking in the web console for a validation error and found nothing. Where should I look?**

Settings errors appear in the server log. Search it for known error text, such as `a key is written twice` or `the server answered 535`. Match on the fragment, because the logged message contains that text and may say more. Read the log before you restart anything.

On Docker Compose:

```bash
docker compose logs migrate cma-server
```

On Kubernetes:

```bash
kubectl -n cma-server logs -l anthropic.com/role=server --tail=-1 --prefix
```

For mail problems there is a second route, since the `check-mail` command also shows the mail errors. Once you've corrected the setting, restart the server.